An online furniture retailer uploads a new version of its product-catalog plugin and immediately tries to roll it out to staff. Some runs fail with `409`, and one failed with `400`.

Both responses can come from content scanning in the Plugins API for Claude Enterprise, and `error.details.error_code` separates them.

`scan_pending` arrives with `409` and means the version's `content_scan` field reads `processing`. The pipeline should retry once the scan finishes. It can look the version up with `GET /v1/organizations/plugins/{plugin_id}/versions/{version}`.

`scan_failed` arrives with `400` and means the scan blocks that version, so it cannot be served to members. The retailer can pick another version instead. `GET /v1/organizations/plugins/{plugin_id}/versions` lists the history, and `POST /v1/organizations/plugins/{plugin_id}` chooses the version members are served.